**Following the Idira SWA setup for the Claude API, but I plan to fetch the identity token in my app. How much of the procedure still applies?**

Keep the first half of the Workload Identity Federation setup: find the issuer URL, check that Anthropic can reach it, work out the SPIFFE ID, and configure the issuer, rule, and service account. A token provider, the function that fetches the JWT-SVID from the Secure Workload Access (SWA) Agent, replaces the rest: running spiffe-helper, setting the file-based variables, calling the API, and checking the result.

Pay attention to the rule. In the file setup, SWA identifies spiffe-helper itself. With a provider, `subject_prefix` must match your workload's own SPIFFE ID, and that ID can differ from spiffe-helper's.